**Knowing when and how a Managed Agents workflow run is over**

A workflow run, the background work an agent starts in the beta Claude Managed Agents API, can end in three ways. Its plan may finish (`completed`), the agent may halt it (`stopped`), or it may fail or hit its time limit (`error`, explained in `result.error`). The outcome is recorded in `result.type` on a single closing event, after which the run has no further `workflow_run.*` events. That event is `workflow_run.status_ended`.